A hotel's guest services lead has three chores for the automated phone callers at his property. One caller needs new wording, a new one is needed for a different purpose, and an old one should be removed. All of them are agents on Bolna, a voice AI platform for building and running phone-calling agents.

The bolna connector for Claude handles these chores with its write tools, the tools that change something in the Bolna account. They create an agent, update an agent's prompts and settings, and delete an agent. The matching tool names are `create_agent`, `update_agent` and `delete_agent`.

He can ask Claude to update the first agent's prompts, create the new agent, and delete the old one. Putting an agent on the phone is a different matter, because the connector cannot place calls, start batches, purchase phone numbers, or spend balance.